**How firm are MCP's published plans?**

A developer who wants to know where the Model Context Protocol (MCP) is heading over the next six to twelve months can find the Core Maintainers' strategic goals, plus the deliverables they expect from Working and Interest Groups, in one document. That document is the MCP roadmap (2026-11-16 update). A listed item carries no guarantee: it can be postponed or arrive in a different form, and priorities can change. Absence from the list is not exclusion either, since unlisted work can still make it into a specification release.